**Q: Claude's first version of my program toolkit is decent, though not something I'd show off. Is that as good as it gets?**

No. Treat the first draft as a starting point and push toward portfolio quality. Review the Excel file, then give Claude feedback aimed at particular elements. Requests like these work:

- "Make the logic model more visual with icons"
- "Tighten the resource budget categories"
- "Add a theory of change narrative to Sheet 2"
- "Create dropdown filters on the evaluation framework"

Each of these points to one part of the workbook and says what should change. The toolkit becomes more sophisticated with every round of that kind of feedback.